**Setting up my first computer use agent with Claude Opus 4.8, and I have to pick a screen size for the images I send. What's a good default, and is there a ceiling?**

Start with 1080p. Internal computer use testing shows that images sent at 1080p give a good balance of performance and cost on Claude Opus 4.8.

There is a ceiling: the maximum resolution is 2576px / 3.75MP. The capability works across resolutions up to that limit, so you aren't tied to one exact size. If cost is a particular concern, 720p or 1366×768 are cheaper choices that still perform strongly. Run your own tests to settle on the ideal resolution for the tasks your agent handles.